So that proposing is the most dangerous thing a merchant agent's model can do, each write tool yields only a staged change carrying a server-generated ID. Approval follows the maker-checker flow, in which one party proposes and another approves, that the business already uses for that kind of change. It arrives through a portal button, a CLI confirmation, or, on Managed Agents, the platform's tool-approval prompt. Limits are checked again when the change is applied, using the current values rather than the staging-time ones. In Anthropic's September 2, 2026 commerce agents guide, the call gated this way is `apply_change`.